`IZoomVideoSDKRecordingHelper` is the helper interface for cloud recording in the Zoom Video SDK for Linux, a C++ library. The video-sdk/linux skill in the partner-built Zoom plugin for Claude (anthropics/knowledge-work-plugins repository) obtains it from the SDK object, `video_sdk_obj`, with `getRecordingHelper()`. The skill calls `startCloudRecording()` only when `canStartRecording()` returns `ZoomVideoSDKErrors_Success`.

```cpp
IZoomVideoSDKRecordingHelper* rec = video_sdk_obj->getRecordingHelper();
if (rec->canStartRecording() == ZoomVideoSDKErrors_Success) {
    rec->startCloudRecording();
}
```